An empty Go module and a plan for a knitting-pattern converter are all a hobbyist has so far. She wants a Claude assistant to do the conversions and needs to know what to download and which packages to name at the top of her file.

Claude Managed Agents is reached through the Anthropic Go SDK, whose module path ends in `/v2`. One command adds it to the project:

```bash
go get github.com/anthropics/anthropic-sdk-go/v2
```

The program then imports these packages:

```go
import (
    "context"

    "github.com/anthropics/anthropic-sdk-go/v2"
    "github.com/anthropics/anthropic-sdk-go/v2/option"
)
```

`context` supplies the value passed first to calls such as `client.Beta.Agents.New`, for example `context.Background()`. The main package provides `anthropic.NewClient()` and the parameter types. The `option` package is needed only when the program sets client options, such as `option.WithAPIKey`. If her converter uses the argument-free `anthropic.NewClient()`, that last import can be left out.